**When a new model launches, I just check its public scores to see if it's better for my lab work. Isn't that enough?**

Claude Academy's "AI Fluency for Scientists (beta)" course argues otherwise. New models come out often, and their public scores say little about your own work. The course teaches you to build a personal benchmark, made up of five tasks, as a repeatable way to measure whether AI is improving at the tasks you care about. With it, you can tell in minutes whether a new model is better at your work. The section "Set benchmarks for the progress that matters to you" also has you decide in advance what you will do when AI does get better.